**The Cloudinary Connector for Claude**

Cloudinary has a connector in the Claude marketplace, at claude.com/marketplace/plugins/cloudinary-connector. The listing carries the tagline "Manage, transform and deliver your images & videos" and offers an "Add to Claude" link for adding the connector to Claude.

The listing describes the connector in one sentence: "The Cloudinary MCP servers enable you to upload, manage, transform, and analyze your media assets." The MCP servers are what the listing credits with these four abilities, and "media assets" is its term for the material being handled, such as the images and videos in the tagline.

Below that description come 22 named tools. Taken together, they cover uploading, downloading, editing and deleting assets, listing what is stored, working with folders, relating assets to one another, searching, and retrieving usage details. The listing gives the tools by name only, so the names are the guide to what each one is for.

Two small groups show how the names divide the work. Searching for assets is split between `search-assets` and `visual-search-assets`, the second marked by the word "visual." Relations between assets also have a pair of tools, `create-asset-relations` and `delete-asset-relations`, one named for making relations and the other for removing them. These four tools account for part of the total of 22, and the remaining 18 deal with the assets themselves, downloads and archives, lists, folders and usage.